**Q: I'm new to this. Where does the personal stuff in a Claude for Financial Advisors prep doc come from, like a client's family news or worries, and can I trace it back?**

That material appears under Relationship Signals in the document that the `/pre-meeting` skill builds. The plugin's fictional Miller demo says that on a real client these signals are sourced from meeting notes (Zocks) and CRM notes fields, and that each signal is cited to where it came from. The sample shows the citation style. Casey's mention that her firm may offer early-retirement packages is tagged "per meeting notes, 6/11", the new grandchild and 529 question is tagged "per CRM notes", and Jordan's anxiety about market headlines is tagged "per meeting notes, 8/02".